A newsroom developer sends a briefing request to her team of agents and then stares at a silent terminal. She wants to see which helpers have started, which have reported back, and when her script can stop waiting.

A multiagent session in Claude Managed Agents (beta) exposes this through its event stream. `session.thread_created` signals a spawned thread and carries `agent_name`. `agent.thread_message_received` signals a teammate's report to the coordinating agent and carries `from_agent_name`. `session.status_idle` signals that the loop can stop. In the Anthropic Python SDK, with `session` returned by `client.beta.sessions.create`:

```python
BETAS = ["managed-agents-2026-04-01"]

with client.beta.sessions.events.stream(session.id, betas=BETAS) as stream:
    for ev in stream:
        if ev.type == "session.thread_created":
            print(f"[spawn] {ev.agent_name}")
        elif ev.type == "agent.thread_message_received":
            print(f"[report] {ev.from_agent_name} returned")
        elif ev.type == "session.status_idle":
            print("[done]")
            break
```

The two name fields differ: spawns use `ev.agent_name`, and reports use `ev.from_agent_name`.